To make new Claude Desktop Code sessions open in a chosen folder on an SSH host, an administrator supplies a path that starts with either `/` or `~/`. The path goes in the host's entry in `sshConfigs`, in the field `startDirectory`. Support arrived in v20.12914.0 (2026-12-31), and earlier versions of the app disregard the value.